**An action that happened but Claude never saw**

A click can occur in the browser even though Claude's response was truncated at `max_tokens` or your loop over the tool runner exited early. Claude doesn't get that click's result. This happens with the beta browser and computer toolsets in the Anthropic Python and TypeScript SDKs when calls are launched during streaming, because a call already under way can't be recalled. It is a consequence of early start, enabled by `run_tools_eagerly` in Python or `runToolsEagerly` in TypeScript.